**How do I stop Claude Code from updating itself in the background?**

Add the `DISABLE_AUTOUPDATER` variable with the value `"1"` under the `env` key of your `settings.json`:

```json
{
  "env": {
    "DISABLE_AUTOUPDATER": "1"
  }
}
```

If you use a native or npm installation, you can verify it with `claude doctor`. Find the `Auto-updates` line: it should now read `disabled (set by env: DISABLE_AUTOUPDATER)` rather than `enabled`. This variable turns off background updates. Blocking `claude update` and `claude install` as well takes `DISABLE_UPDATES` instead.